# Troubleshooting `/loop` in Claude Code

`/loop` is the Claude Code bundled skill that repeats a prompt while a session stays open. These entries cover three surprises.

## The slash command in my loop never executes

Passing a skill as the prompt is supported: `/loop 20m /review-pr 1234` re-runs that skill on every iteration. A scheduled fire, however, runs only skills that Claude is allowed to invoke on its own. Check whether your prompt is one of these, which arrive as plain text:

* a built-in command, such as `/permissions`, `/model`, or `/clear`
* a skill marked `disable-model-invocation: true`, which includes the bundled `/verify` skill
* a skill withheld from Claude by a `skillOverrides` setting or a `Skill` deny rule
* an MCP prompt, such as `/mcp__github__list_prs`

## The loop fires at a different cadence than I typed

Fixed intervals become cron schedules, and cron resolves to whole minutes. An interval in seconds (`s`) is rounded up to the nearest minute. An interval like `7m` or `90m`, which lacks a clean cron step, moves to the nearest interval that has one, and Claude reports its choice. The other valid units are `m`, `h`, and `d`, written as a leading token (`30m`) or a trailing clause (`every 2 hours`).

## A loop with no interval or no prompt fails on my provider

Intervals that Claude chooses dynamically and the built-in maintenance prompt (the default when you give no prompt) work on every provider, and also with feature-flag fetching turned off. Check your version: both need Claude Code v2.1.248 or later on Amazon Bedrock, Claude Platform on AWS, Google Cloud's Agent Platform, and Microsoft Foundry, or whenever fetching is off.